**Q: I want my Zoom meeting app to show people in a custom arrangement instead of the usual grid. Does Anthropic's Zoom plugin for Claude have anything on that?**

Yes. The Zoom plugin lives in Anthropic's knowledge-work-plugins GitHub repository under `partner-built/zoom-plugin`, and its `zoom-apps-sdk` skill contains an example guide at `skills/zoom-apps-sdk/examples/layers-immersive.md`. That guide covers immersive mode, a feature of the Zoom Apps SDK Layers API. Immersive mode creates custom video layouts that replace the standard gallery view, so an app can position participant video feeds, backgrounds and web content anywhere on screen. The guide includes a quick start, descriptions of the drawing methods and a complete podcast layout example.